The Customization Notes at the end of `skill-template.md`, the template of the data-context-extractor skill in Anthropic's data plugin (anthropics/knowledge-work-plugins), guide Claude while it generates a company data analysis skill. Claude is told to fill all placeholders so that no `[PLACEHOLDER]` text is left, and to remove unused sections, with the example "If they don't have dashboards, remove that section." Another note says to keep the skill scannable by using tables and code blocks liberally.